**Q: I just finished the grader for my first Claude API eval. Is there a quick sanity check before I pay for a run over the whole case set?**

Read a handful of the outputs it marked wrong. For each one, decide whether the model really failed or whether the grader, the function that turns an output into a score, made the mistake.

The threshold is roughly one in ten. If more than that share of the failures look like grader errors, fix the grader before any full pass. Skipping the fix distorts your comparison: when you test two prompts or models against each other, part of what you measure is which variant happens to match the grader's blind spots, and that gets mixed into what you meant to measure.